An expense-management assistant usually takes follow-up messages without trouble. Now and then, though, a message fails with a 400, typically while the agent is waiting for a manager to approve an action.

Claude Managed Agents restricts input in two session states: `stop_reason: requires_action`, when a call is waiting on the client, and `budget_reached`, when the session is paused at its budget. In both, only settle events are accepted, and a `user.message` is rejected with a 400. At the budget cap, the settle events are `user.tool_confirmation`, `user.tool_result`, `user.custom_tool_result` and `user.interrupt`.

For the approval case, the app should resolve the pending call before sending the message: `user.tool_confirmation` approves or denies a paused tool call, and `user.custom_tool_result` answers a custom tool. Sessions that use async tools differ, since one that is waiting on the client usually accepts a `user.message`.